A product manager sees several existing brand names listed in a memo about her launch name and asks whether customers would really mix them up. She wants a yes or no. The `/ip-legal:clearance` skill in the ip-legal plugin of Anthropic's claude-for-legal repository does not give one. The purpose of its similar marks check is to "find potentially confusingly similar prior marks," not to decide whether confusion is likely; that is the attorney's call. The skill explains that likelihood of confusion depends on factors a structured triage cannot fully assess, and it never concludes "not confusingly similar." Her list is therefore a set of candidates for counsel to weigh. Even a "no obvious conflicts" result would mean only that the triage found nothing, and a registered trademark attorney evaluates before anyone adopts, files or invests in the mark.